**I sent in my AI for Science application mid-month and we have experiments that need Claude next week. When will Anthropic look at it?**

Anthropic evaluates AI for Science Program submissions on the first Monday of each month, a schedule it uses to keep the program manageable and sustainable. A mid-month application therefore waits until an evaluation on a first Monday. That doesn't have to stall your experiments: if the timeline is a real obstacle, you can simply purchase API credits in the interim. A Claude Console account gives API access to the Claude model family right away, with no need for program approval.